**Q: Claude starts writing its answer the moment my API request arrives, right?**

No. Claude does a large amount of preprocessing on your input before it produces any output. The order is:

1. It tokenizes the prompt, which means breaking it into smaller pieces called tokens.
2. It creates embeddings for each token.
3. It adds context based on the surrounding text.
4. Only then does it generate the output text.

If you send "Summarize this long text:" followed by a document, the first three steps work on your input message alone, and the fourth produces the summary. Those first three steps are the work that the Claude API's prompt caching feature can save and reuse on later requests.